After Claude calls a tool, the new MCP App view (a rendered instance of the app's UI) may take the place of an older one in the side panel or in full screen. The older view goes back to the conversation, on the condition that it supports the display mode used there, `inline`. Its script can see the result in the host context, where the `displayMode` field now has the value `inline`.